**How far to trust `marketplace_sync_plugin_not_scannable`**

`marketplace_sync_plugin_not_scannable` flags a plugin whose files validation estimates to be too repetitive for the content scan. It is a warning in marketplace validation reports from the Claude Enterprise Plugins API, and two limits apply to it. Its presence says nothing about your settings, since the report includes it even for organizations that do not scan plugins. Its absence proves nothing either, because a scan can end `errored` for a plugin that never received the warning.